A researcher who hopes to be paid for a Claude jailbreak or prompt injection will not receive money by submitting it to Anthropic's HackerOne program for model safety reports. Monetary rewards are not on offer there, because Anthropic set it up for disclosure and explicitly says it isn't a bug bounty. Its name reflects that purpose: the Model Safety Disclosure Program.